Every session that can use a Claude Tag Bundle gets that Bundle's instructions for Claude added to its own instructions. Not every Bundle carries such text, and one without it reports null. In the public beta Anthropic Terraform provider, the text can be read from the `instructions` attribute of each entry in the `items` list of the `anthropic_beta_claude_tag_bundles` data source.